**Q: I'm new to the Zoom Video SDK for Web and can't work out where the chat methods live. Do I create some chat object up front, before the user joins?**

No, you get it after joining the session, and you ask the main Video SDK client for it. The chat guide in the partner-built Zoom plugin for Claude (in Anthropic's knowledge-work-plugins repository) shows the call:

```javascript
// Get chat client after joining session
const chatClient = client.getChatClient();
```

The returned object, the chat client, carries the chat methods such as `sendToAll`, `send`, `getReceivers`, `getHistory`, `getPrivilege` and `sendFile`. Chat events work differently: the guide registers listeners such as `chat-on-message` on the main `client` with `client.on(...)`.